Before each release, a job-matching site checks the résumé feedback that Claude Opus 5.6 writes, but only in English. The feature also ships in Arabic, Indonesian and Polish, and nobody can say whether those versions are any good.

The team should define success criteria, meaning concrete statements of what good feedback looks like, and build evaluations that measure output against them in each language the site supports. General evaluation methods apply here: the English check can be repeated for Arabic, Indonesian and Polish, with results kept per language.

Published benchmarks cannot settle the question. On Global-MMLU, Claude Opus 5.6 reaches 99.2% of its English score in both Arabic and Indonesian (zero-shot, with adaptive thinking at `max` effort), but those scores do not measure résumé feedback. Polish is not among the languages with published scores. Claude is capable in many languages beyond those, and performance varies by language, so direct testing matters.